**Trusted Devices credentials expire**

Trusted Devices is the setting, available on Pro, Max, Ultra, Team, and Enterprise plans and off by default, that requires an enrolled device for Claude Code Remote Control. Each browser, phone, or desktop app enrolls its own credential. Those credentials expire on their own if they are not renewed. As a result, a device that goes unused drops off the trusted list automatically, without the member having to remove it by hand in account settings.